A derivatives analyst at an asset manager has been asked whether options on a stock index look expensive. She wants one workflow that covers the whole volatility picture instead of a series of separate data pulls.

The `/analyze-option-vol` command is built for this job. It belongs to the LSEG Financial Analytics Plugin, a partner-built plugin in Anthropic's anthropics/financial-services GitHub repository. For a chosen underlying asset, the command does three things: it generates the volatility surface (implied volatility across strikes and expiries), prices options with full Greeks (the option price's sensitivities, such as delta and vega), and compares implied volatility with realized volatility. It draws on LSEG's volatility surface, option pricing and historical data tools. The implied-versus-realized comparison addresses her question, because the resulting report opens by stating whether implied vol is rich or cheap against realized.